**What to put in a prompt for an investment memo**

Marcus, a first-year analyst, is about to type "write me a memo on this stock" into Claude and suspects that the request is too thin. A memo prompt for Claude should state three things: the company being evaluated, the metrics that drive the decision, and the deliverable format.

Claude Academy's example prompt does this for CloudBridge Technologies and names the platform for each data pull. It asks Daloopa for revenue, operating margins and free cash flow for the last 12 quarters, and it asks Kensho for competitors listed in SEC filings. It lists the analyses, such as free cash flow conversion and customer concentration risks. It also lists the Word memo's sections: executive summary with recommendation, business overview, financial performance, competitive positioning, valuation assessment and key risks.

This connector-based workflow uses Claude Enterprise capabilities, and the data connectors may require provider subscriptions or licenses.